**Claude Code in the Build and Deploy stages**

Claude Code, Anthropic's coding agent, covers Build and Deploy, the third and fourth of five stages in the software development lifecycle. In Build, it helps implement code, write and execute tests, and create commits and PRs (pull requests). In Deploy, it helps automate CI/CD (continuous integration and delivery pipelines), configure environments, and manage deployments. These two stages come after Discover and Design and before Support and scale.